Sofia builds Windows desktop software on a machine without Git Bash. Her script runs before Claude Code's tool calls and exits 1 to flag risky but permitted commands. Those warnings now block the calls. She wants warnings to pass and crashes to stop everything.

The script is a shell-form `PreToolUse` command hook. Adding `"onFailure": "continue"` lets the call go ahead when the hook fails, but it goes ahead on exit code 1 whether that signals a warning or a crash. Instead, she sets `"onFailure": "block"` (Claude Code v2.1.295 or later) and changes the script to exit 0 where it warns. To keep the warning visible on `PreToolUse`, the script prints it to stdout as the `systemMessage` field of one JSON object:

```json
{"systemMessage": "Warning: this command modifies build outputs"}
```

Warned calls then proceed, and a crash blocks the call.